**Worked example: four questions to Claude through Clear Street Studio**

The marketplace listing for the Clear Street Studio connector gives four example prompts. Suppose a user with Clear Street accounts works through them in one sitting.

The user opens with "What are my largest positions across all accounts today?" To learn which accounts are in reach, the same user can draw on the connector's reference data, which lists the accounts and entities they have access to.

Next comes a narrower request: "Show me yesterday's filled orders in account ABC123." It names one account and one day. The connector's activity search is scoped in a similar way, covering an account or a legal entity over a date range.

The third prompt moves to the entity level: "Summarize P&L for my entity this month." Summaries of P&L (profit and loss) belong to the same capability as custodial holdings and real-time holdings, all viewable across the user's accounts.

The last prompt turns to lending: "Is TSLA on the easy-to-borrow list, and what locates do I have open?"

The split between accounts and entities also shows in the connector's tool names, which come in matching pairs:

```
studio-public-api.get_account
studio-public-api.get_entity

studio-public-api.get_account_pnl_summary
studio-public-api.get_entity_pnl_summary

studio-public-api.fetch_account_activity
studio-public-api.fetch_entity_activity

studio-public-api.fetch_account_real_time_activity
studio-public-api.fetch_entity_real_time_activity
```